**Q: So here's a puzzle. My build is running as an async tool call, and meanwhile Claude asks for two other tools. Should I stall those until the build is done so everything goes back together?**

Don't stall them. On the Claude Messages API, an async call is one you answered at once with a `status: "running"` result, and Claude calling other tools afterwards means it has other work to do. Answer those calls in the usual way, with ordinary `tool_result` blocks.

The build's outcome travels on its own schedule. Once the build has finished, put its result, a second `tool_result` with the build call's `tool_use_id`, in the next message that you send. Your application has to keep track of the build in the meantime, since the API doesn't report which calls are running.